**Briefing for Claude Enterprise and Team administrators: the unified Claude**

**What changed.** Anthropic announced on September 16, 2026 that Claude Cowork, its separate place for bigger work, and chat were becoming one experience. Anthropic says Claude now works out what a task needs, so what Cowork and Claude Design (its tool for visual work) can do is reachable from any conversation. Those conversations draw on the context, skills, and connectors that each user already has.

**What Anthropic promised organizations.** Neither Enterprise nor Team was in the first wave of the rollout. Anthropic said at the time that Team and Free plans would follow soon, and it committed to contacting Enterprise admins at least 30 days before anything changed for their organizations.

**When it became generally available.** Two later updates to the announcement gave the dates:

- Claude Enterprise reached general availability on October 23.
- Claude Team reached general availability on November 12.

**A decision left to Enterprise admins.** The same announcement launched Claude Docs, for documents, and Claude Slides, for presentations, and brought Claude Design into Claude conversations. As of September 16, 2026, these three tools were in beta and limited to paid plans. Enterprise admins choose when to turn them on.

An Enterprise admin thus had two things to track from the announcement: the arrival of the unified experience, which came with a minimum of 30 days' notice, and the timing of the three beta tools, which was the admin's own choice.